To read an existing Anthropic environment from Terraform, the only value you must supply is its identifier, passed as the String argument `environment_id`. You may also pass `betas`, a List of String, but it can be left out. Nothing else can be configured, because the remaining attributes are all read-only. This is the input schema of `anthropic_beta_environment`, a data source in Anthropic's Terraform provider, which is in public beta under the address `anthropics/anthropic`.